Samuel wants Claude Cowork to rename and sort scanned contracts on his laptop, and he wonders how much of his drive and the internet Claude can reach.

On files, Claude can read and write only in folders he has connected. On the network, access follows the egress settings he has configured, meaning the permissions for outbound connections. Those egress permissions don't apply to the web fetch or web search tools, or to MCPs, including Claude in Chrome.

Within the folders he grants, Claude can take real actions on his behalf. Samuel should review Claude's planned actions before allowing it to proceed, and be most careful with sensitive files. Local file access also needs the Claude Desktop app for macOS or Windows, open and connected.